**Settings and tools for cross-session messaging**

Three Claude Code settings relate to cross-session messaging, the feature that delivers text between sessions: `crossSessionInbound`, `isolatePeerMachines` and `dialogExpiry`. Setting `crossSessionInbound` to `refuse` makes Claude Code discard the incoming messages that the setting covers. Setting `isolatePeerMachines` to `true` requires approval before a message reaches a session beyond this machine:

```json
{
  "isolatePeerMachines": true
}
```

Claude uses two tools for the feature. `ListAgents` discovers the target and `SendMessage` sends the text, and the user never calls either one directly.